**`served_version_pinned` after a served-version change**

`served_version_pinned` is the plugin field in the Claude Enterprise Plugins API that shows whether a plugin is pinned, that is, held on a chosen version so that new uploads are stored without being served automatically. Every successful `POST /v1/organizations/plugins/{plugin_id}` pins the plugin to the version sent, and the returned plugin shows `"served_version_pinned": true`. A pinned plugin cannot be unpinned, either through the API or in claude.ai. Sending the version that is already served also pins a plugin that was unpinned.